A leaderboard at a mobile-puzzle publisher is meant to show how many security controls the IT team has looked at this quarter. The developer counts empty sign-off fields as untouched work, and the team says the number is far too harsh.

The Compliance API's Security posture response shows only some attestations, the recorded verdicts people save on controls. A `null` `attestation` therefore proves nothing about whether anyone attested. Failed attestations are never shown, nor is anything on an information-only control. On an automatic control, every attestation that does appear is an accepted risk, so a Completed one leaves no object behind.

The Activity Feed suits the leaderboard better, because it also records attestations of the kinds this response leaves out. The Security posture endpoint remains the place to read each control's current `status` and `rating`.